To shrink trace files, the developer of a Claude-powered machine-parts quoting tool replaced every attachment with a short size note. Now nobody reviewing a failed quote can see which drawing the customer sent.

In traces for eval hill-climbing, the loop of scoring a Claude app, changing it and scoring again, a bare placeholder like this one is only a fallback:

```
<[binary: 12kB]>
```

It suits a non-text payload that isn't worth keeping. The drawings matter for diagnosing failures, so each belongs in a sidecar file that the trace references where it appeared in the turn: `![](<path from flow root>)` for an image, a link for anything else. With a reference in place, the report can show a thumbnail and the analyzer subagent, which proposes changes from transcripts, can open the file. Embedding the raw base64 is not the alternative, since it bloats the trace.